Marco organizes conferences, and the developer who maintains his email agent keeps three copies of the vendor payment data: one shaped for a graph, one for a spreadsheet-style view and one for a calendar-like strip. The copies keep drifting apart.

One copy is enough under the UI State and Components Specification, the design document in the email-agent demo of anthropics/claude-agent-sdk-demos. There, UI state is persistent, structured data held in a database, and components are React components that render it in the chat interface. Reusability is a stated design goal: multiple components can render the same state differently. The architecture shows a chart, a table and a timeline all reading from a single UI state.

Marco's developer would store the payments once as a UI state and write three components against it, one per view.